**`find_materials_for_lesson` for OpenSciEd lessons**

`find_materials_for_lesson` is the Learning Commons Knowledge Graph call that `k12-lesson-differentiation` (anthropics/k12-teacher-skills) makes once the OpenSciEd lesson is confirmed:

```
find_materials_for_lesson(lessonIdentifier)
```

Claude extracts the anchoring phenomenon, the unit driving question, the lesson's investigative phenomenon or question, its position in the unit storyline, which SEPs (science and engineering practices) and CCCs (crosscutting concepts) are foregrounded, and any routines or activity structures used. If `find_curriculum_lessons` returned multiple candidates, Claude first echoes their `fullOrdinalName` and `lessonName` to the teacher to confirm which is meant.